A genealogy research tool serializes its backup-model config from typed structs, and empty fields go out as `null`. Backup answers seem to ignore the thinking and speed set on the main request.

This follows from how server-side fallback (beta, Claude API) reads `null` on a `fallbacks` entry. Under `server-side-fallback-2026-07-01`, `null` unsets the value, so the attempt skips the request's setting and takes the fallback model's default:

```json
{ "model": "<permitted fallback model>", "thinking": null, "speed": null }
```

A client library that writes unset fields as `null` thus clears these settings on every entry. The fix is to omit empty fields, as the SDK does. One exception is `max_tokens`, where `null` counts as not set. Under `server-side-fallback-2026-06-01`, `null` on an entry simply counts as not set.